A breach of a control band, the range a monitored metric is expected to stay within, can lead Claude to undo a deployment under the "closing the loop" play of Stage 6: Maintenance. The undo path therefore needs to be shown to work before that moment arrives. For this reason Anthropic's AI-native SDLC playbook asks teams to reduce rollback to one command the agent can run, practice it regularly in staging, and make it the most rehearsed path in the pipeline.